A session in Claude Managed Agents (beta) is a running agent instance within an environment, and it references both when it is created. The two parameters are named differently in the Python SDK: the agent's ID goes in `agent`, and the environment's ID goes in `environment_id`.

```python
session = client.beta.sessions.create(
    agent=agent.id,
    environment_id=environment.id,
    title="Quickstart session",
)

print(f"Session ID: {session.id}")
```

`agent` and `environment` here are the objects returned by `client.beta.agents.create` and `client.beta.environments.create`.